**I'm writing a parser for the telemetry destination test response in the Claude API. What shape should I expect?**

The beta endpoint `POST /v1/organizations/telemetry_destinations/{destination_id}/test` returns a `BetaTelemetryDestinationTestResponse` object with two fields. The top-level `type` is `"telemetry_destination_test"`, and `result` describes how the test went. A passing test looks like this:

```json
{
  "result": {
    "type": "success"
  },
  "type": "telemetry_destination_test"
}
```

Keep the two `type` fields apart in your parser. The outer one names the kind of object, while the one inside `result` is `success` or `failure` and gives the outcome.